Dmitri, a systems administrator, keeps a shell profile that writes a log line each time it loads. He refused the first command Claude Code proposed one morning, yet the log showed that his profile had run. He wants to know why and how to stop it.

This follows from a speed improvement in Claude Code 2.1.327. To make a session's first Bash command faster, shell start-up files may now run before that command is approved, even if it is then refused.

One variable turns the behavior off:

```
CLAUDE_CODE_DISABLE_SHELL_HEAD_START=1
```

With it set, Dmitri gives up that gain on the first Bash command, and his start-up files no longer get the early run.